Claude's individual plans carry two usage limits, one that applies every 5 hours and one that applies every week. For the 5-hour limit, Free is listed as "Limited", Pro as 1x and Max as 5x, and Ultra has no 5-hour limit for verified accounts. For the weekly limit, Free is "Limited", Pro is 1x, Max is 5x and Ultra is 10x. Anthropic notes that how fast a user reaches a limit depends on the model used, how long the chats are and how large the files are.